**Q: We keep a lot of files and notes in Filevine. Am I right that the Claude connector has separate tools for documents, folders and notes?**

That's correct. Among the tools listed for the Filevine API Connector in the Claude marketplace are four document tools, four folder tools and one note tool:

```
get_fv_app_DocumentSearch
get_fv_app_DocumentSeries
get_fv_app_Documents
get_fv_app_Documents_2
get_fv_app_Folders
get_fv_app_Folders_2
get_fv_app_Folders_children
get_fv_app_Folders_list
get_fv_app_Notes
```

The document group is `get_fv_app_DocumentSearch`, `get_fv_app_DocumentSeries`, `get_fv_app_Documents` and `get_fv_app_Documents_2`. The folder group is the four names beginning with `get_fv_app_Folders`, and notes are covered by `get_fv_app_Notes`.